An HR generalist ran a dismissal review for a remote designer, then learned that the designer has been working from another state for months. Does the analysis still hold? Possibly not. The termination-review skill in the employment-legal plugin (Anthropic's claude-for-legal repository) carries an explicit jurisdiction assumption. The review assumes the jurisdiction stated in Step 1, where basic facts such as the place of work are gathered, and any defaults from the Jurisdictional footprint in the plugin's `CLAUDE.md` configuration. The skill notes that employment rules, final-pay timing, release requirements and notice obligations vary materially by jurisdiction. If the employee works in a different state or country, or if choice of law is contested, the analysis may not apply as written. The designer's move is a case that this warning describes.